**I assumed Claude API compaction kicks in after a certain number of messages. We're 60 turns deep on `claude-opus-5-6` and nothing has been summarized. Is it broken?**

Probably not, because the trigger doesn't count messages. Compaction, the beta feature that summarizes earlier context server-side, measures its trigger in input tokens, and the default is 150K. Sixty short turns can sit well below that figure.

Once compaction is enabled on the request, you don't start the summary yourself. It happens automatically when the input tokens reach the trigger, and the API returns a `compaction` block that you must pass back on later requests. In the TypeScript SDK, `client.beta.messages.create` enables it with `betas: ["compact-2026-01-12"]` and the `compact_20260112` edit. Supported models are Fable / Mythos 5/5.1/5.2, Opus 4.6+ and Sonnet 4.6+.